At a property management firm, Samuel exempted a connector tool from automated review. He worries that he has also removed the confirmation prompt that agents rely on before the tool runs.

In Claude Desktop on 3P, naming a connector tool in `permissions.allow` in Claude Code managed settings removes the Auto mode classifier's review in the Claude tab, but other rules survive. A `permissions.ask` or `permissions.deny` rule for the same tool still applies. A `toolPolicy` of `"ask"` in `managedMcpServers` goes on asking when `parentSettingsBehavior` stays set to `"merge"` in that file:

```json
{
  "parentSettingsBehavior": "merge",
  "permissions": {
    "allow": ["mcp__tickets__create_ticket"]
  }
}
```

Samuel should confirm that the `"merge"` line is present and keep destructive tools out of the allow list.